**A teammate with edit rights can't tag our project, which is on the new version of Claude projects. I thought any editor could?**

That is the general rule for project tags on Claude Enterprise, but the new version of projects (beta) is stricter: only the person who created the project can tag it. Ask the creator to add the tag and its value, such as `cost_code` set to `CC-1042`.

The Admin API isn't a workaround, because it can't tag projects on the new version yet. Organizations that require trusted devices can't tag these projects yet either. Project tags are themselves a beta feature.